**Q: `query()` looks simpler than `ClaudeSDKClient`. I've got one custom Python tool made with `@tool`. Any reason not to use the simple one?**

Yes: the custom tool points you to `ClaudeSDKClient`. In the Claude Agent SDK, the standalone `query()` function is stateless and suits one-off calls that rely on built-in tools such as Read or Grep. Custom tools are bundled with `create_sdk_mcp_server` into an in-process MCP server, and the persistent transport of `ClaudeSDKClient` handles the in-process MCP handshake.

```python
async with ClaudeSDKClient(options=options) as client:
    await client.query("Lunch with Acme, $47")
    async for event in client.receive_response():
        print(event)
```

Here `options` is a `ClaudeAgentOptions` with your server in `mcp_servers` and the tool named in `allowed_tools`. The `client.query(...)` method in this snippet belongs to the client and is distinct from the stateless `query()` function.